**I learn best by drilling. Does StudyFetch make flashcards and practice questions, or is it only a chat tutor?**

StudyFetch includes study tools in addition to Spark.E, its AI tutor, and Claude powers those tools too. Anthropic's case study on StudyFetch lists three of them. The platform generates spaced-repetition flashcards, which are intended to help with retention. It creates practice questions that come with detailed explanations. And when a student submits a response, it provides real-time feedback on that response. A student who prefers drilling therefore has flashcards and explained practice questions to work through, with feedback arriving as they answer.